# Auditing channel managers in Claude Tag

Claude Tag, the Claude app for Slack, lets an organization delegate a channel's setup to channel managers. What those managers do is written to the organization's audit log, and that log is read through the Compliance API.

The **Activity** page at `claude.ai/admin-settings/claude-tag/audit` is a different record, despite the word in its address. It covers scheduled work, memory, and network events, and it doesn't list channel manager events.

Three categories of event appear in the audit log.

**Role channel assignments.** An entry is made when a channel is assigned to a channel manager role or removed from it. The entry gives the role and the number of channels before and after the change.

**Credential changes.** Every credential that a manager creates, updates, rotates, or deletes is logged. The entry identifies the Slack workspace and the channel the credential was for, plus the roles that granted the permission. That last detail separates a channel manager's change from an Owner's. Secrets never appear in the log.

**Configure page changes.** The Configure page opens on claude.ai from the **Configure** link in any Claude reply. When a manager saves settings there, such as the default model, repositories, or channel instructions, the log records which fields changed. It doesn't hold the values that were entered.

These rules set what the log can answer. It can show that a manager saved new channel instructions, but the wording of those instructions isn't in it. It can show that a credential was rotated for a given channel under a given role, but the new secret can't be read from it.